**I thought Claude always retried by itself after API server errors in Slack. Mine ended with "and stopped after retrying" and it's been sitting there. Why?**

Automatic retries aren't guaranteed in every case. Claude Tag's API server error message ends "and stopped after retrying. Mention me to continue." in two situations: the automatic retries (up to three) have run out, or the session isn't a thread session.

With that ending, no further retry is scheduled, so waiting won't restart anything. Mention Claude in the same thread and it resumes. The errors came from the API serving the session, and the work isn't lost. Only the version of the message that says "I'll retry automatically" lets you leave it alone.